`pluginConfigs`, `blockedMarketplaces`, and `disableSideloadFlags` are examples of keys that, set on a device, stop Claude Desktop versions before 19.56994.0 from copying any plugin's hooks to SSH hosts. From Claude Desktop 19.56994.0, that protection no longer holds: even with such a key set, Claude Desktop can copy the hooks that Claude Code runs on the device. Administrators who depend on these keys should set `allowManagedHooksOnly` or `disableAllHooks` in Claude Code managed settings before devices update to 19.56994.0 or later.